Halfway through a long chat with Claude about whether to renew an office lease, move, or go remote, Grace realizes she is scrolling up and down to compare paragraphs. She would rather see the choices laid out visually.

She can do that without leaving the conversation. Claude Whiteboards, a shared board where Claude organizes ideas into diagrams, flows, and groups, can be started from any chat by asking Claude for a whiteboard. Grace types: "Put the options for this decision on a whiteboard, with the trade-offs of each."

Other requests work the same way, such as "Start a whiteboard to plan our product launch" or "Map this process on a whiteboard from start to finish."

Claude Whiteboards is in beta on Pro, Max, Ultra, Team, and Enterprise plans. On Enterprise it is off until it's turned on in Organization settings > Artifacts.